A ski resort's developer has a snow-report agent working on Claude Managed Agents and now wants it to run on a timetable. His Python SDK was installed a while ago, and he is unsure whether it supports scheduling.

Scheduled runs use deployments, which are newer than the rest of Managed Agents. An installed CLI or SDK may not expose `ant beta:deployments`, `client.beta.deployments` or `client.beta.deployment_runs`, so he checks before writing against them:

```sh
ant beta:deployments --help
```

```python
hasattr(client.beta, "deployments")
```

If they are missing, raw HTTP is the fallback. He sends the request to `POST /v1/deployments` with the `managed-agents-2026-04-01` beta header, and he leaves an upgrade note in the code marking which parts simplify to SDK calls once a newer version is installed.